**Why does my `limit=100` user listing print everybody?**

*I called `client.beta.organization.users.list(limit=100)` in a loop expecting it to stop, and it kept going through the whole org. I only want a quick look at the first few people.*

In the Anthropic Python SDK, iterating an Admin API list call fetches every page for you, so the loop runs until the organization's users are exhausted. To see only the first few, cap the iteration yourself with `itertools.islice`:

```python
from itertools import islice

for user in islice(client.beta.organization.users.list(limit=100), 10):
    print(user.email, user.role)
```

That prints ten users and stops. The `client.beta.organization` namespace, which wraps the Admin API's `/v1/organizations` endpoints, first shipped in `anthropic` 1.1.0. Your client needs an admin credential, because an API key scoped to a single workspace can't call the Admin API.